After repairing the login Keychain on her Mac, Elena sees a `claude doctor` report with no Keychain warning. Her Claude Code login was saved to the plaintext `~/.claude/.credentials.json` file while the Keychain was rejecting writes, and she wants it in encrypted storage.

With the macOS Keychain writable again, she runs `/logout` in Claude Code, then runs `claude` and logs in again. The new login is stored in the Keychain.

Logging out removes more than the login, so Elena should plan for it. Claude Code deletes credentials such as her login, saved MCP server logins, and plugin secrets from both the Keychain and the plaintext file. After signing back in, she has to re-authorize her MCP servers and re-enter her plugin secrets.